# Questions About What Stays Fixed in a Managed Agents Session

These answers concern Claude Managed Agents, which is in beta.

**Can I swap the model halfway through a session?**
No. After creation, `tools` and `mcp_servers` are the only parts of the agent configuration open to change. If a session should use a `model`, `system`, or `skills` value that differs from the agent's, pass it as an agent configuration override in the request that creates the session.

**My agent has an `inference_geo` pin. Can one session run without it?**
Yes, provided that you decide at creation. A `model` override can clear the pin, or set one, for that single session. The other place to set the pin is on the agent when you save it. Once the session exists, the model configuration and its pin are locked.

**The agent needs new standing instructions mid-task. Can I edit `system`?**
The configured `system` field holds for the entire lifetime of the session. You can add to the guidance instead: send a `system.message` event, which appends system-level guidance on models that support it.

**If `tools` can change, why did my update get a 400 on an `idle` session?**
An open workflow run causes that error, and a paused run is open just as a running one is. Sending an interrupt won't help, since runs survive it. Either ask the agent through a `user.message` to stop its runs, or hold the update until all of them have ended.